# Worked Example: A $100,000 Lead Generation Budget

This example applies the budget guidance in the campaign-plan skill, part of Anthropic's marketing plugin in `anthropics/knowledge-work-plugins`, to a hypothetical $100,000 budget.

**Step 1: Apply the channel allocation framework.** The skill describes these ranges as a common starting framework that should be adjusted to goals and historical data.

- Paid acquisition (search ads, social ads, display) takes 30-40%, or $30,000-$40,000.
- Content production (blog, video, design, ebooks) takes 20-30%, or $20,000-$30,000.
- Events and sponsorships (conferences, webinars, meetups) take 10-20%, or $10,000-$20,000.
- Tools and technology (analytics, automation, CRM) take 10-15%, or $10,000-$15,000.
- Testing and experimentation (new channels, A/B tests, pilots) take 5-10%, or $5,000-$10,000.

**Step 2: Concentrate the paid spend.** The skill's budget optimization principles put 60-70% of the paid budget into the highest-confidence channel. With a paid budget of $40,000, that channel receives $24,000-$28,000. The principles also say to reserve 15-20% for testing new channels or tactics.

**Step 3: Cover what media spend leaves out.** The plan accounts for production costs as well as media spend, and it includes a 10-15% contingency for unexpected opportunities or overruns.

**Step 4: Revisit the split every month.** The skill says to shift budget monthly based on performance data ("do not set and forget"). For a lead generation campaign its success metrics are total leads, the volume of new contacts; marketing qualified leads (MQLs), those meeting a quality threshold; cost per lead (CPL), which reflects efficiency of spend; lead-to-MQL conversion rate, which reflects the quality of leads generated; and pipeline influenced, the revenue opportunity created.